Direct, imperative instructions are the goal when writing a Claude Code plugin skill, so a line such as "You should start by reading the configuration file." becomes "Start by reading the configuration file." Second person should not appear anywhere in the skill. That guidance comes from skill-development, a skill in Anthropic's plugin-dev toolkit, which lists second-person writing among its common mistakes.